A developer of a sheet-music indexing service stores staff positions as fractions of page height. His 1075×1520 scans go to a standard-resolution-tier Claude model, and he divides each y value by 1316. The stored positions are all slightly too high on the page.

The number 1316 is the padded height. Claude pads every image, whether or not it was resized, up to the next multiple of 28 pixels along the bottom and right edges. His scan is resized to 924×1307 and then padded to 924×1316. The added strip is empty, and the page content occupies only the un-padded area.

Normalizing or rescaling must always use the resized dimensions, because dividing by the padded ones scales every coordinate by a small amount. His corrected Python code is:

```python
norm_x = x / 924
norm_y = y / 1307
```